**Object with no `properties` comes back empty**

*Structured outputs, Claude API. My JSON Schema has an object field with no `properties` declared. Request succeeds, field is always `{}`. Bug?*

That is expected behavior. The Claude API accepts an object whose `properties` is empty or missing, so the request doesn't fail. However, structured outputs let Claude return only the keys a schema lists, because `additionalProperties` has to be `false`. An object that lists nothing has exactly one possible value, `{}`.

This schema is accepted but can never hold data:

```json
{
  "type": "object",
  "properties": {},
  "additionalProperties": false
}
```

Declare the keys under `properties` if you know them. Otherwise, model the data as an array of items that each have a `key` and a `value`.